Yusuf is building a small customization for his Claude Code session and has Claude edit the files for it. After an update, every single edit in that folder stopped to ask his permission. Earlier, he had placed a link there pointing to a shared network drive.

The folder is the session's mods folder. Claude Code 2.1.326 (November 16, 2026) changed edits in a session's mods folder to ask more often, and changed sandboxed commands to write to fewer folders. Some extra prompts are therefore expected.

A prompt on every edit has a specific fix: remove any link in the mods folder that points to an unreadable path or a network path. Yusuf's link to the shared drive is that kind of link, so he should delete it and check the folder for others like it.